# Forum answer: "Do I need one vault per agent for workload authorization grants?"

**Question.** I run a multiagent session in Claude Managed Agents, and three agents call the same MCP server. We have beta access to workload authorization grants (WAG), where each agent reaches the server as itself. Should I build three vaults so that the server can tell them apart?

**Answer.** One vault is enough. A `wag` credential describes the server to be called and says nothing about the caller. When Anthropic signs a grant, the short-lived JWT that it exchanges for an access token, the grant carries the ID of the agent making the call. Each agent therefore receives an access token of its own, even though all three draw on the same vault.

Create the vault first. In the Python SDK:

```python
vault = client.beta.vaults.create(display_name="Service accounts")
print(vault.id)
```

The printed ID looks like `vlt_011CZkZDLs7fYzm1hXNPeRjv`, and you supply it when you add the `wag` credential.

The individual agents matter more at the next stage, when you register your organization's issuer URL with the MCP server's authorization server and grant your agents access. The server might ask for one of two things:

- **Agent IDs.** List every agent in the multiagent session that calls the server, which means all three of yours. An inline agent is a special case, because it acts under the identity of the session's agent.
- **A workspace ID.** Supply the workspace in which the sessions run. This reaches further than a list, as it covers every agent in that workspace now and every agent added later.

After registration, sessions need nothing unusual. Reference the vault at session creation just as you would a vault holding any other kind of credential.